**We acquired a company and need their Slack workspace in Claude Tag, which is in read-only mode. What are our options?**

It depends on how the workspace relates to what's already connected.

If it needs a new connection, as a workspace or as an Enterprise Grid, an organization owner is allowed to make that connection with the mode on.

If the workspace belongs to a Grid that is already connected, adding it by hand is refused. Someone can use Claude in that workspace for the first time instead, which is allowed and sets the workspace up automatically.

Read-only mode restricts manual changes in claude.ai and Slack and is part of the Claude Tag API, a beta feature for Claude Enterprise organizations only.